**How much does prompt caching really save? I've seen very different numbers.**

The spread is real: savings depend on how many turns a task runs, since a short loop re-reads less context. Anthropic priced recorded token counts with and without Claude's cache discount, each model at its default effort:

| Workload | Model | Uncached cost versus cached |
| --- | --- | --- |
| Claude Managed Agents task set (short sessions) | Claude Haiku 5.5 | 1.7 times |
| SWE-bench Pro | Claude Sonnet 5.5 | 3.1 times |
| SWE-bench Pro | Claude Opus 5.5 | 3.3 times |
| Small agent triaging bug reports | Claude Sonnet 5.5 | 7.3 times |

The figures compare average token cost per task. They are directional, so your own ratio needs measuring on your workload.